**Loading a plugin from a read-only folder**

Read-only plugin folders load in Claude Code from version 2.1.325, dated November 13, 2026, because plugin MCP bundles stopped being unpacked into `.mcpb-cache` in the plugin's own folder and went under the plugins directory instead. Expect a single repeat download of any bundle obtained by URL. The bundle formats covered are `.mcpb` and `.dxt`.